# Test plan for the background helpers of a Python async tool loop

These checks cover Anthropic's Python example for Claude's async tools, where an application runs a slow tool in the background and reports later. None of them needs an API request.

`start_tests(tool_use_id, tool_input)` submits `run_tests`, a stand-in that blocks on `stop.wait(timeout=10)` and then returns a fixed summary without progress updates. `take_finished(seconds)` collects results; its core is:

```python
futures.wait(running.values(), timeout=seconds, return_when=futures.FIRST_COMPLETED)
for tool_use_id, future in list(running.items()):
    if not future.done():
        continue
    del running[tool_use_id]
    package = packages.pop(tool_use_id)
    error = future.exception()
```

**Case 1: timeout.** Start `{"package": "api"}`, then call `take_finished(1)`. Expect `[]`, since the future isn't done after one second.

**Case 2: success.** Call `take_finished(30)` next. It returns when the first call completes, well before 30 seconds. With `error` equal to `None`, expect one normal final result whose content is `api: 227 passed, 1 failed (test_login)`, and expect the ID gone from `running` and `packages`.

**Case 3: batch.** Start two packages, sleep 12 seconds, and collect once. Every done future is picked up, so expect two results.

**Case 4: rejected input.** Pass `{}` and then `{"package": 7}`. Each returns `"status": "failed"` with `Missing input: package`, and `running` gains no entry because no work is submitted.

**Case 5: stop.** Run this last. Start `api`, set the `stop` event (a `threading.Event`), and collect. The stand-in raises `RuntimeError("The test run was stopped.")`, and the failure format `f"{package}: {type(error).__name__}: {error}"` gives `"status": "failed"` with:

```text
api: RuntimeError: The test run was stopped.
```